Claude Tag was built for collaboration inside a channel of a team workspace like Slack. Anyone in the channel can build on a request that already exists or give Claude something new to tackle. Claude breaks each task down into steps, which lets everyone see its progress while it works. Team and Enterprise accounts can use Claude Tag.